In an `org_security_control_attestation_updated` activity, `control` is a string naming the security control that a Security posture attestation applies to. The Activity Feed of Anthropic's Compliance API sends values such as this one:

```json
"control": "directory_sync_enabled"
```

Another example is `oauth_conditional_access`. Handle the string as opaque, and pass along any value that is not documented. Controls come in three kinds (automatic, manual, and information-only), but the activity does not say which kind the named control is.